**Q: Three different tags on citations in use-case-triage. Why not one?**

Because a single tag would hide which citations need the most checking. The use-case-triage skill in Anthropic's ai-governance-legal plugin (claude-for-legal repository) sorts citations drawn from the model's own knowledge into three tiers:

- `[settled]` for stable, well-known references
- `[verify]` for real citations that should be verified
- `[verify-pinpoint]` for specific article numbers and similar pinpoints, which carry the highest fabrication risk

According to the skill, the tiering surfaces the real verification work, since "a reader who verifies everything verifies nothing." For that reason Claude is instructed never to strip the tags or collapse them together.